**MCP Inspector authorization across clients**

The MCP Inspector implements the full Model Context Protocol (MCP) authorization flow, which is based on OAuth, in each of its three clients: the web app, the command-line client (CLI) and the terminal interface (TUI). It does so because remote MCP servers usually require authorization. Tokens obtained in any of the three are shared on disk, so a login completed once in one client is usable in the other two.